One parameter on ordinary requests is all the code this Claude API behavior asks for. Once input tokens hit the trigger that the developer set, the API decides to have older turns summarized. No history rewrite follows on the application's side: the developer appends the response in the normal way, and the API itself discards everything preceding the compaction block. This beta feature is compaction at a token threshold.